An on-call engineer at a media company sees failed file fetches from the Claude API in the logs. The logging records only the HTTP status, so several different problems all show up as "400" and he cannot tell them apart.

The detail he needs is in the response body. When the Claude API's Download File endpoint (`GET /v1/files/{file_id}/content`) returns one of its specific errors, the code is the value of `error.details.error_code`. Logging that field separates, for example, `file_not_downloadable` from `organization_on_hold`, which both arrive with HTTP status 400.

His handler should not assume that every failure is one of these specific codes. The Download File endpoint can also return the general HTTP errors that any Claude API method can return, so he keeps a fallback branch for those and logs the status alongside `error.details.error_code`.